**Q: I never asked for a team, yet Claude Code launched a teammate when I expected an ordinary subagent. Why?**

This follows from having agent teams enabled. While the experimental feature is on through `CLAUDE_CODE_EXPERIMENTAL_AGENT_TEAMS=1`, any subagent that Claude names in the lead's session launches as a teammate. Claude can name subagents on its own, so it can happen during delegation that you never framed as team work.

The two differ in how they operate. A subagent works within a single session and returns its result to the caller, while a teammate is a fully independent Claude Code instance that communicates directly with other teammates. Setting the variable to `0` turns agent teams off and makes named subagents launch as subagents again.